**Checking whether a Claude Code plugin manifest will load**

To learn whether the `.claude-plugin/plugin.json` manifest of a Claude Code plugin is acceptable, an author runs a shell command against the directory that holds the plugin. The verdict is `Validation failed`, `Validation passed with warnings`, or, for a manifest that loads with nothing flagged, `Validation passed`. Its answer is the authoritative one for manifests. The command is `claude plugin validate`, shown here for a plugin in `./my-plugin`:

```bash
claude plugin validate ./my-plugin
```